**Worked example: revising a draft under the executive-briefing skill**

Suppose a draft briefing contains the three lines below, and it is to be revised to match the `executive-briefing` skill from Anthropic's claude-agent-sdk-demos repository, which instructs Claude on turning research into briefings for executives. The scenario is hypothetical; the figures are the skill's own examples.

- "The cost came to $2,347,892."
- "The new process shows a 900% improvement."
- "The proposal should be reviewed."

**The cost line.** The skill's data rules call for rounding so that numbers read easily, which turns "$2,347,892" into "$2.3M". They also call for comparing a figure with a benchmark or an earlier period and for highlighting deltas and trends, so the revision would place the $2.3M beside such a reference figure and show the change.

**The improvement line.** Comparisons should resonate with the reader. The skill prefers "10x faster" to "900% improvement", so the line is rewritten with the multiple.

**The review line.** It names nobody and sets no time. In the skill's one-page template, Recommended Actions are numbered, and each is written in this shape:

```
1. [Action] - [Owner] - [Timeline]
```

The revision supplies the action of reviewing the proposal, the person responsible and the timeline.

**The missing label.** The draft says nothing about how well supported it is, and the skill tells Claude always to indicate a confidence level. Verified data backed by multiple reliable sources earns HIGH CONFIDENCE. Good sources that leave some gaps earn MEDIUM CONFIDENCE. Limited data or emerging information is marked LOW CONFIDENCE.